Finding a company's organization during Claude Console sign-up, through the feature called organization discovery, isn't the only route to membership. A colleague who is already in the organization may send a message inviting the person to join, and so may an Admin. This route is the email invitation, and sending one is not limited to Admins, because existing members of the Console organization can be the sender.